An admin at a Claude Enterprise organization may find a plugin still loading for Claude in Slack after restricting it to a group of members or marking it `not_available` in its installation settings. The fix is removal wherever the plugin was added, with the caveat that sessions already running might retain it. Loading can persist this way when the plugin is held by a Claude Tag Bundle, whose plugin list is editable through the beta Claude Tag API.